**I'm defining types for the Claude API's External Keys errors. Each one has its own details type holding the error code, correct?**

Correct. Every External Keys error in the Claude API has a `details` object that contains its `error_code`, and each of the four errors has a matching type:

- `ExternalKeyChangedErrorDetails` holds `error_code: "external_key_changed"`.
- `ExternalKeyInWorkspacePolicyErrorDetails` holds `error_code: "external_key_in_workspace_policy"`.
- `ExternalKeyValidationFailedErrorDetails` holds `error_code: "external_key_validation_failed"`.
- `ExternalKeyValidationTimedOutErrorDetails` holds `error_code: "external_key_validation_timed_out"`.

The type names follow the error codes word for word, written in capitalized form with `ErrorDetails` at the end. The `external_key_changed` error returns HTTP status 409, and the other three return HTTP status 400.